**We have one app on the first-party Claude API and another on Vertex. Same eval, same token counts, so same cost?**

Don't assume so. The dollar cost of a full eval run is tokens multiplied by the per-token prices of the provider that the app calls. First-party Claude API pricing covers first-party use only, so it is the right basis for your first app and the wrong one for your second.

For the Vertex app, get Vertex's rate card and price the tokens from that. The same goes for Bedrock or any other provider. If you're building the estimate for someone else's app, ask them for their provider's rates. In every case the token counts should come from the `usage` measured in a pilot run.